Marcus maintains an internal reporting tool for a university's IT department. When the request for Claude token figures fails, his script logs only the HTTP status number, and the on-call staff cannot tell one failure from another.

The script uses Get Token Usage By Dimension (`GET /v1/organizations/analytics/usage`), a beta analytics endpoint of the Claude API. For this endpoint, the specific error code sits in the response body, at the path `error.details.error_code`. Trimmed to that path, a body carrying the endpoint's own code looks like this:

```json
{
  "error": {
    "details": {
      "error_code": "cmek_key_disabled"
    }
  }
}
```

Marcus should parse the JSON body of a failed call and log that nested value beside the status. The code `cmek_key_disabled` arrives with HTTP status 400. The endpoint can also return the Claude API's general HTTP errors, so the status number remains worth logging.